**`args` and `commandWindows` inside `inference.credential`**

A bootstrap server that responds to Claude Desktop on 3P in the nested `bootstrap-config-v2` format can place two fields beside `command` in `inference.credential`. The `args` field supplies arguments to the credential helper, the executable that prints the inference token, and `commandWindows` supplies its Windows path. Delivery of either falls under the same user-consent rule as the helper path. They correspond to the keys `inferenceCredentialHelperArgs` and `inferenceCredentialHelperWindows`.